A system prompt line for interleaved thinking (Claude reasoning about a tool's result before its next call or answer) reads as follows:

```text
After each tool result, reflect on what it shows and plan your next step before you act.
```

The instruction asks a supported model, such as Claude Fable 5.2, to consider what came back and to plan before acting. It is meant for cases where Claude moves on too fast, and raising effort is the alternative way to get more reflection.